`tools` and `mcp_servers` each have a dependency check when an `agent_with_overrides` request in Claude Managed Agents (beta) tries to clear them with `null` or an empty array. Both checks look at the session's effective configuration, meaning what it would run with once overrides are applied. Clearing `tools` returns a 400 error if effective `skills` is non-empty, because skills require the `read` tool. Clearing `mcp_servers` returns a 400 error if effective `tools` still holds an `mcp_toolset` that references one of the agent's servers.